**What `eval-audit-and-sweep` produces on tau2-bench**

The `eval-audit-and-sweep` skill, part of Anthropic's "Picking the Right Model" workshop materials for Claude Code, turns Sierra's tau2-bench benchmark into a comparison of configurations. It builds the full model x thinking x effort grid, in which each cell combines a model with an extended thinking setting and an effort setting. It runs that grid across multiple trials. The output is three comparison plots: pass rate vs output tokens, pass rate vs cost, and pass rate vs latency.